A cardiologist designing a placebo-controlled trial knows the study drug slows the heart in some people. Any nurse taking a pulse might work out who is on active treatment, and he wonders whether the protocol should admit this.

It should, according to the NIH-FDA clinical trial protocol template that accompanies the clinical-trial-protocol skill in Anthropic's anthropics/healthcare repository. Section 6.3 notes that blinding is sometimes attempted but known to be imperfect because of obvious effects of the study intervention or control product in some participants. Its examples are dry mouth, bradycardia (slow heart rate), fever, injection site reactions and changes in laboratory data. Such problems or potential problems should be identified. If there are plans to assess their magnitude or manage them, those should be described too, such as having endpoint measurements carried out by staff shielded from information that might reveal study group assignment.